An administrator at a ticket-resale marketplace is offboarding a contractor and assumes that removing him will shut off every Claude API key he touched. Afterward, his Claude Code sessions no longer work, but an old pricing script he set up keeps running.

On Claude Platform, the outcome depends on key type. The script uses a workspace key, a legacy key that has no owner. Such keys continue to work when a user is removed from the workspace, the area of the organization that holds a project's API usage.

His coding sessions used a key in the Claude Code workspace, which Anthropic creates automatically when a member first signs in to Claude Code with a Claude Console account. Each key there is bound to the member who created it and stops working on that member's removal. The administrator should review legacy workspace keys separately during offboarding.